Creating a HackerOne account is the first step for a would-be jailbreak tester who lacks one, and it should come before the application. The reason is that Anthropic invites accepted applicants directly on HackerOne. Applications are looked at on a rolling basis, and only people who are accepted get the invite. This is how a person joins Anthropic's Model Safety Bug Bounty Program.